**What exactly gets checked in Manual mode?**

Two things: shell commands, and the sub-agents that Claude starts. That is the scope of the model provider's review for Claude tab sessions in **Manual** mode when Claude Desktop 19.28495.1 or later runs on an LLM gateway deployment. The review is done by the model provider behind your gateway, which returns its decision on an action, known as a verdict. Keep the tab in mind when you explain this to users, because a Code session in **Manual** mode doesn't ask the provider to review its shell commands.